Inside a hospital-equipment distributor, a developer builds a parts-lookup assistant and wants zero retention on Claude's most capable models, with safety records in the company's bucket. The distributor has a Business Associate Agreement (BAA) with Anthropic. Her idea is to order through whichever cloud approves faster, AWS or Google.

Neither route is open at present. For an organization with a BAA, Enterprise Frontier Safeguards (EFS), the beta Zero Data Retention (ZDR) offering, is not currently available on Amazon Bedrock or on Claude Models on Google Cloud (Google managed).

Claude Platform has a condition of its own. Accepting the terms there gives EFS access only to organizations that don't process protected health information (PHI), with or without a BAA. A company that has both a BAA and Legacy ZDR uses EFS in a new organization.